**How do plugin subagents show up in Claude Code's @ picker?**

They're listed under their scoped name, which puts the plugin's name in front of the agent's name with a colon between them. A `code-reviewer` subagent from a plugin called `my-plugin` appears in the @-mention typeahead as:

```text
my-plugin:code-reviewer
```

When the plugin organizes its agents into subfolders, the subfolder becomes part of that name too:

```text
my-plugin:review:security
```

This applies to subagents from plugins that are enabled. To run one for a single task, type `@` and select the scoped entry from the typeahead, the same way you would pick a file.